An election-night explainer bot at a regional newspaper is drawing heavy traffic, and the editor wants both tokens and dollars for the evening so far. The developer's daily reports show nothing past midnight UTC.

On a Console organization, same-day figures come from two places. For tokens, the legacy `GET /v1/organizations/usage_report/messages` with `bucket_width=1h` or `1m` lags by about 30 minutes, and each bucket appears only after it ends. With `1d` it stops at the last UTC midnight, which explains the gap.

For dollars, the legacy `cost_report` is daily and also stops at the last UTC midnight. Today's spending comes only from `GET /v1/organizations/analytics/cost`, in the beta Usage and Cost Analytics API, and only up to the response's `data_refreshed_at`. That data typically lands within 4 hours, so the dollar figure will usually trail the token count.